**Am I right that the Zoom plugin's React captions example stores in-progress text separately from finished lines, with one in-progress line per speaker and source?**

You have it right. The `LiveTranscription` component for the Zoom Video SDK for Web holds final captions in a state array called `transcriptions`. Interim captions, the ones still being updated, live in a `Map` named `interimMap`. Its key joins the speaker's user ID to the message source, which is `'caption'` or `'translation'`:

```typescript
const [transcriptions, setTranscriptions] = useState<TranscriptionEntry[]>([]);
const [interimMap] = useState(new Map<string, TranscriptionEntry>());

// in the caption handler
const key = `${userId}-${source}`;
```

Because of that key, every speaker and source pair has exactly one interim slot, and a speaker's caption and translation occupy different slots.